During code review at a sports statistics startup, a reviewer flags a Go function that walks through the company's bulk match-recap jobs. The loop prints each ID and the function returns, with nothing that would report a failure along the way.

The jobs are batches on Claude's Message Batches API, listed with `client.Messages.Batches.ListAutoPaging` from the Claude Go SDK. Its iterator has three methods that belong together. `iter.Next()` is the loop condition, `iter.Current()` gives the batch at the present position, and `iter.Err()` is called once the loop has finished to catch any error. The reviewed function lacked the third step.

```go
iter := client.Messages.Batches.ListAutoPaging(ctx, anthropic.MessageBatchListParams{Limit: anthropic.Int(20)})
for iter.Next() {
    fmt.Println(iter.Current().ID)
}
if err := iter.Err(); err != nil {
    log.Fatal(err)
}
```

The error check sits after the closing brace of the `for` loop.